Support chats at an online furniture shop begin on Claude Haiku 5.5. Midway through, the backend rewrites the customer's first message to insert an order number, then escalates to Claude Opus 5.5. The team expected the stronger model to start with a clean slate, yet the earlier reasoning goes missing after escalation.

The cause is the preserved-thinking prefix check on the Claude API, which verifies that the conversation before each replayed `thinking` block is unchanged. Claude Opus 5.5 reads Claude Haiku 5.5's blocks, and a model that reads a block also prefix-checks it. Moving a conversation up therefore does not clear an edit made before the switch. This pairing was observed on 2026-10-14 to give a `prefix_binding_mismatch` drop after an edit to the first user message.

Escalation is not the thing to repair. The backend should leave that message intact, keep the history append-only, and send the same `messages`, thinking blocks included.